While debugging with a database assistant built on the Claude API, an engineer pasted a live password into the chat. The product's developer hesitates to scrub it, because editing history makes Claude's earlier reasoning invalid.

Safety and privacy come before preserved thinking. A secret, or personal data that must be deleted, is removed from every message and every summary that holds it, and from `system` and `tools` as well. If a compaction block (which stands in for compacted older turns) holds the text, delete that block and start from a summary of your own.

The reasoning needs cleaning too. Delete every `thinking` and `redacted_thinking` block after the first place the password appeared, or all of them if it was in `system` or `tools`, since each block can repeat the text. This removal is deliberate and is not a history edit to undo later.